**Q: I've just added the Baton plugin, but my machine already holds plenty of earlier work. Do I have to start from an empty slate?**

You don't. Baton, the persistent-memory plugin for Claude Code, has a skill called `baton-inventory` that maps the work already on your machine into Baton task folders. In Baton a task is a folder with a logbook, so the skill covers both parts: it categorises the past work and reconstructs the logbooks. It is intended to be used once, right after Baton is installed, which fits your case. It also applies later, when Claude is asked to find where past work lives.